Amara curates Claude Code plugins for an engineering department. One of them helps only the few people who touch the legacy mainframe bridge, and she wants it available to everyone yet switched off until someone asks for it.

Claude Code 2.1.154, released May 28, 2026, let plugins declare `defaultEnabled: false`, either in the plugin's `plugin.json` or in a marketplace entry:

```json
{ "defaultEnabled": false }
```

The engineers who needed such a plugin enabled it with `/plugin` inside a session or with `claude plugin enable` on the command line.

One exception mattered for Amara's planning. Dependencies of enabled plugins were still enabled automatically. If another enabled plugin depended on her mainframe plugin, it would be turned on for that user despite the `defaultEnabled: false` declaration.